A retail chain's BI developer joins sales to stores in Amazon Redshift each night, and the job now runs past opening time. The Redshift performance tips in the sql-queries skill, from Anthropic's Data Analyst plugin, give him a checklist. He can check the query plan with `EXPLAIN` and watch for DS_BCAST and DS_DIST, which signal the cross-node data movement the skill says to avoid. Distribution keys (DISTKEY) should be designed for collocated joins, and sort keys (SORTKEY) belong on frequently filtered columns. The skill also says to run `ANALYZE` and `VACUUM` regularly and to use late-binding views for schema flexibility. His report lists values in one comma-separated string, which Redshift builds this way:

```sql
LISTAGG(column, ', ') WITHIN GROUP (ORDER BY column)
```